A controller at a construction firm asks Ben, the administrator, when private messages to Claude from staff without Claude accounts cost the company money. In Claude Tag, such a one-to-one DM bills to the organization only when all of these hold:

- The Slack workspace is paired to that Claude organization.
- The toggle restricting who can use Claude is off (default).
- **Allow direct messages** is on (default).
- Claude is on for the workspace: **Enable Claude Tag in this workspace** is on, or **Respond in all channels** on the **Slack** page is on when the workspace follows it. If the **Slack** page has the single **Respond in channels** switch instead, that switch is on.
- The sender is a full workspace member and not a Slack guest.

Otherwise Claude doesn't act on the DM and nothing bills, so messages from subcontractors who are Slack guests aren't billed.